An accountant at a crypto fund is checking a new rule that groups a wallet's small ledger entries. She notices three older, switched-off versions of a similar rule and wonders whether the review should treat them as conflicts.

The tres-rollup-review skill in the TRES Finance plugin for Claude Code leaves them out. A rollup rule claims sub-transactions that match its filters, and the skill treats only Active and Pending rules as live. It tells Claude never to query, compare against or flag DISABLED rules, because they are superseded versions. When the skill looks for other rules that might overlap with hers, it considers Active rules, Pending rules and other candidates, so her three disabled versions never appear as findings.